**Automatic actions, external connections and command-line programs in a plugin**

To have something happen automatically on a session event, for example before Claude uses a tool, a Claude Enterprise plugin includes a hook. Reaching the tools and data held in a different system calls for a Model Context Protocol connection, which is the MCP server component. Letting Claude execute a command-line program is the job of the CLI component. A plugin, the package type handled by the Plugins API, can carry these three in any combination, along with skills, commands and agents.